**I don't want Claude rewriting my whole draft. Can it mark it up the way a colleague would?**

It can. With file creation, Claude can redline or edit a document, which means that it leaves suggestions and comments on your text. You work with it much as you would with a real coworker reviewing your draft: you read through what it proposes, take the feedback you want, and leave the rest.

To get this, upload the document and ask Claude for suggestions and comments. For instance, you might ask it to redline a memo and comment wherever the argument is unclear. Claude returns the file to you, and the decisions about what to change stay with you.